**Q: Why is the Verification Portal asking me to run a CLI command for my CVP application? Also, we have a dozen AWS accounts. Can I connect them all?**

The command proves that you are an admin. When you apply to Anthropic's Cyber Verification Program (CVP) with a cloud account, the Verification Portal prompts you to link your cloud service provider account with a CLI command, which verifies your admin status on that account.

Twelve is over the limit. You can link up to 10 GCP projects or AWS accounts, so you'll have to pick which of your AWS accounts to connect. After linking, open Programs, choose "Cyber Verification Program," click "Apply," complete the application, accept the terms, and submit.